**Q: Can I just enable CVP on our default workspace in Claude Console so everyone has it?**

No, the Cyber Verification Program (CVP) can't be assigned to the default workspace, and you should add only users who need the advanced cyber capabilities. After approval, an organization admin does this in Claude Console:

1. Sign in and create a new workspace, or pick an existing non-default one.
2. Add only the users who should get access.
3. Open the Programs page and select the card for your tier, such as "Defense Access."
4. In the Workspaces table, turn on the Access switch for that workspace.

The workspace stays inactive until it also meets the program's requirements, so check its row for anything left to fix.